**Questions about params on a resumed message thread (Anthropic Go SDK, beta)**

A message thread keeps a conversation on the server, and a resume continues one of its turns that stopped early.

*Do the stopped call's params need to be repeated on the resume?*
The resume reuses them, along with the credentials. The reuse lasts for that request and no further.

*When do per-call values have to be sent again?*
After any call that failed, after a stream that broke, when a token is passed, and when resumption is disabled.

*Is anything left out of the reuse?*
Yes. Neither `FallbackCreditToken` nor request options are reused. An option such as `option.WithAPIKey` has to appear again on the call that resumes.

*How is a reused param swapped for another value?*
One param at a time. Pass it to the resuming call, or give it a different value in `thread.Params` or in a tool runner's `Params`.

*Why did assigning a field in `thread.Params` change nothing?*
The field probably held that value already. Assigning the value it holds does not count as a replacement, and this is true of the zero value too.

*Can `option.WithHeader` override a reused param?*
No, it does not replace one.

*Can the resume move to another model or another set of MCP servers?*
No. Most request fields have to match the stopped call, and that covers the model, user profile, workspace and the choice of MCP servers.